**Which tool calls can stay open**

An *async call* on the Claude Messages API is a tool call whose first result is a running result, meaning a `tool_result` block with `status: "running"`. The call stays open until a final result (any other `tool_result` block for that call) appears in `messages`. The feature, async tools, works on Claude Opus 4.8 and newer models, and it applies to one category of call only: a call to a custom tool that the request defines. Both halves of that rule count. If a later request drops the tool's definition, the call can't be async.

Several kinds of call fall outside the rule. Calls to server tools and to tools of the MCP connector can't be async. Neither can a call to the wait tool, the `wait_20261101` entry that Claude uses when it has nothing to do or say until a result arrives. A call that Claude's code made through programmatic tool calling is excluded as well.

Anthropic-schema client tools are an easy case to misjudge, because they are client tools. The bash, text editor, memory and computer use tools belong to this group, and none of their calls can receive a running result. An agent that launches slow commands through the bash tool needs a custom tool for those commands if they are to run asynchronously.

The last exclusion depends on the content of the result instead of the kind of tool. When a result carries `tool_reference` blocks, as in custom tool search, the call can't be async. The application lets the tool finish and then answers with a single final result that contains only those blocks.